**Turn one works great: Claude calls my MCP tool and I get a chart. On the follow-up turn I get a 400. My follow-up code still sends `mcp-client-2025-11-20`, but I assumed the newer header only mattered when fetching the image. What's wrong?**

The header is the cause. With the MCP connector (beta) in the Messages API, `mcp-client-2026-11-21` is needed on later turns as well. A request that has an image inside an `mcp_tool_result` block (the block holding an MCP tool's output) returns a 400 error under any other `mcp-client` header, and your conversation history now contains such an image.

To continue, do two things: return the assistant message exactly as you received it, and keep sending `mcp-client-2026-11-21`. Replace the older header instead of adding to it, since pairing `mcp-client-2026-11-21` with another `mcp-client` header also returns a 400.